**Q: I've been pulling the same usage and cost reports with `ant` since the 1.x days and figured they're still the current ones. Did something replace them?**

Newer reports exist, and the older ones were relabeled. Anthropic CLI (`ant`) 2.2.0, released on 2026-10-23, added usage and cost reports by dimension and marked the older reports as legacy. That release also added support for message threads.

The reports were extended a few weeks later. Version 2.8.0, released on 2026-11-09, added parent organization filtering and grouping to the usage and cost reports. You need 2.2.0 or later for reports by dimension, and 2.8.0 or later to filter or group by parent organization.